Homebrewers ask a brewing chat to scale recipes over several messages. One user found that a hop quantity from the first reply was wrong and that the assistant never mentioned it later. The chat runs on Claude Fable 5.2 with a system prompt written for Claude Opus 5.5.

That prompt contains the two sentences Anthropic offered for Claude Opus 5.5 chat prompts: one tells the model to treat an earlier answer as done, and the other to focus its thinking on the new message. In Anthropic's testing at `high` effort, these instructions reduced Claude Fable 5.2's thinking on follow-up questions, and the model became far less likely to point out mistakes in its earlier answers.

Later quantities depend on earlier ones here, so the developer should remove both sentences. Products where re-examination matters less should test whether the model still points out its own mistakes before adopting them.